**Who can see a token typed into the environment dialog**

Marcus, an engineering manager, was setting up a Claude Code cloud environment that six colleagues would use. He was about to type the team's issue tracker token into the variables field, and thought of hiding it in the startup script as an alternative.

Neither location hides it. Anyone who uses a Claude Code cloud environment can read both its environment variables and its setup script, the script that runs before Claude starts working. The dialog's note under **Environment variables** says this and warns against putting secrets there.

Because the environment is Anthropic-hosted, Marcus stores the token as a network secret. He adds it once on the environment, and the agent proxy attaches it to requests for the hosts he lists. This works only for keys the agent proxy can attach; others stay in an environment variable.